Replacing a vault credential with a token that names the agent takes one addition to the agent's MCP server entry in self-hosted Claude Managed Agents. The MCP server then receives a short-lived JWT as a bearer token in `Authorization`. Holding that JWT is enough to act as the agent at its audience until expiry, so the server's operator must be someone you trust. Beside `type`, `name` and `url`, the entry gains an `auth` field of type `agent_token`:

```yaml
mcp_servers:
  - type: url
    name: tickets
    url: https://mcp-gateway.example.com/tickets
    auth:
      type: agent_token
      audience: https://mcp-gateway.example.com
```